An accountant who has joined a friends' investment club is asked to judge whether a company they are considering is financially sound. He wants its statements and a few standard ratios in front of him before the next meeting.

The Alpha Vantage MCP Server, which can be added to Claude from the Claude marketplace, pulls this kind of data. It supplies company fundamentals and financial statements, along with the P/E ratio (price to earnings), EPS (earnings per share), market cap and dividend yield. Three of its listed tools relate directly to his task: `COMPANY_OVERVIEW`, `BALANCE_SHEET` and `CASH_FLOW`. The latter two are named after financial statements he already reads in his own work, the balance sheet and the cash flow statement, so he knows where to begin his review of the company.